When Claude creates a pull request during a Claude Code session, that session becomes linked to the pull request automatically. Finding it again later takes only the pull request's number or URL: pass either one to the CLI flag `--from-pr`, and the session picker opens showing just the linked sessions.

```bash
claude --from-pr 123
```

Accepted URLs are those of GitHub and GitHub Enterprise pull requests, GitLab merge requests, and Bitbucket pull requests.